Calling an outside API or keeping data in persistent storage was not possible for an app built as an interactive artifact in the Claude app, as of Anthropic's July 25, 2025 article, and the Claude API available inside it was a text-based completion API only. Anthropic marked the external API restriction with "(yet)." These three items made up its list of current limitations for Claude-powered artifacts.